**When kids are busy reading or writing, I never quite know what to watch for as I walk around. Does the `k12-lesson-plan-creation` skill cover that in its ELA plans?**

The "Lesson sequence" section handles it with look-fors, which are student behaviors for the teacher to observe. Anthropic's skill gives 3 or more look-fors to every phase where students work, including reading, word work, writing and sorting. Each one names the specific student behavior, why it matters for the standard, and what to do. Discussion phases have their own requirement in these English language arts plans: every one gets specific text-dependent prompts rather than generic ones.